**What exactly gets sent to Zoom to obtain a Server-to-Server OAuth token in the Zoom plugin's Redis example? I can never remember the grant type.**

The grant type is `account_credentials`. In the Redis caching example of the Zoom plugin, a partner-built Claude plugin in Anthropic's knowledge-work-plugins repository, the `getToken` function in `utils/token.js` POSTs to `https://zoom.us/oauth/token`. Its body is form-encoded rather than JSON and has two fields, built with the `query-string` package, imported as `qs`:

```javascript
qs.stringify({
  grant_type: 'account_credentials',
  account_id: ZOOM_ACCOUNT_ID
})
```

`ZOOM_ACCOUNT_ID` is read from `process.env`. The request sets the `Content-Type` header to `application/x-www-form-urlencoded` to match that body.